**How a multi-hop question gets answered from a graph**

To answer a question that crosses several relations, a portion of the graph is serialized and given to Claude. Getting to that point takes earlier work: the graph has to be assembled in memory, variant names for the same entity must be merged into one canonical node by Claude instead of by fragile string-similarity rules, and the typed entities and subject–predicate–object triples must first be pulled from text with structured outputs (schema-constrained responses). This sequence is the pipeline of the Claude Cookbook guide "Knowledge graph construction with Claude".